**Per-message effort or a top-level edit: the recommendation**

Per-message effort, a Claude API beta on select models, sets a new effort level through a `system` message inside `messages`. It is the preferred method for varying effort within a single conversation. The alternative, editing the request's top-level effort value from one request to the next, carries two costs. It can invalidate all or part of the prompt cache. On Claude Fable 5.1 it also steers less reliably, because the model tends to stay consistent with earlier replies that were written at the previous level.